An infrastructure lead at a securities firm is listing tasks for a Claude agent deployment on AWS. He needs to know what to set up first and what has to happen before release.

The implementation timeline template in Anthropic's financial services guide to building autonomous AI agents lists milestones for both points. Its first phase, Technical Foundation, covers Bedrock setup in a production VPC (virtual private cloud) with security controls per FFIEC guidelines, Claude model access and testing, and MCP server deployment for 1-2 data sources. The expected outcome is secure infrastructure meeting compliance requirements.

Its third phase, Production Readiness, covers an information security review, a model risk assessment under SR 11-7 (a model risk guideline), business continuity planning and a controlled production release. That phase is expected to end with an approved agent in production with monitoring.